A freelance developer, Ines, keeps her plugin in a `src` folder and loads it into Claude Code with the `--plugin-dir` flag while she works. She wants to run its test cases with the plugin loaded that same way.

The `name@inline` target of `claude plugin eval` covers this. It runs every case of a plugin folder that is loaded with `--plugin-dir`:

```bash
claude --plugin-dir ./src plugin eval my-plugin@inline
```

The part before `@inline` is the name declared in the plugin's `plugin.json` manifest, here `my-plugin`, while `./src` is the folder's path and goes to `--plugin-dir`.

This target requires Claude Code v2.1.349 or later, which is newer than the v2.1.269 minimum for plugin evals in general. Ines checks her version with `claude --version` and upgrades with `claude update`.